**Receiving an uppercase scheme or host**

An MCP implementation may be handed a server identifier such as `HTTPS://MCP.EXAMPLE.COM`. For robustness and interoperability, it SHOULD accept that spelling of the scheme and host, as version 2026-07-28 of the Model Context Protocol authorization specification recommends. Uppercase is tolerated but is not the standard form. Lowercase scheme and host components are what make up the canonical server URI, the identifier carried in the `resource` parameter.